A data engineer's worker executes an agent's tool calls on his own servers. It collects pending work whenever the session reports that it is idle. On one session the idle report does not come, and the calls pile up unanswered.

This concerns `user.tool_result` in Managed Agents (beta) on the Claude API, an event valid only on `self_hosted` environments. Its `tool_use_id`, 1 to 128 characters, is the id of the matching `agent.tool_use` event. That id can be found in the last `session.status_idle` event's `stop_reason.event_ids` field. However, a session with `async_tools` enabled may never enter the idle state.

For such sessions, the worker watches `agent.tool_use` events instead of session status. It runs a call only when `evaluated_permission` is `allow` or a `user.tool_confirmation` allowed it, then posts to `POST /v1/sessions/{session_id}/events`:

```json
{
  "events": [
    {
      "type": "user.tool_result",
      "tool_use_id": "<id of the agent.tool_use event>"
    }
  ]
}
```